A round in eval hill-climbing of a Claude-powered app is a test of exactly one hypothesis about why cases fail. The hypothesis becomes one patch, and after the eval runs, the patch stays in full or is reverted in full. It may edit many places, provided they all follow from that hypothesis. Unrelated fixes stay out of it. The only exception is the breadth pass, which bundles fixes for gaps that are each too small to measure alone.